**Q: Do Claude Code's repository-plugin restrictions also hit plugins I keep in my home directory?**

No. A plugin that you save under your own `~/.claude/skills/` is exempt from both the workspace trust check and the component limits. Those rules exist for project-scope plugins, whose content arrives from a repository. For those, Claude Code waits for you to trust the folder, asks for per-server approval of MCP servers, skips servers declared as `.mcpb` or `.dxt` bundles or from files outside the plugin directory, and doesn't load background monitors.

None of that applies to the personal location. An administrator can still block plugins in `~/.claude/skills/` through managed settings, which is a separate mechanism.